Grants, funders and past winners are the three subjects named across a set of five tools in one Claude marketplace plugin. For grants there are `search_grants` and `get_grant`. Funders have a matching pair, `search_funders` and `get_funder`. The fifth tool, `get_past_winners`, has no search counterpart in the list. All five come with Granted, a plugin for grant discovery that can be added to Claude.